Personalized investment strategies, as set out in Anthropic's financial services guide to building autonomous AI agents, combine market analysis with individual client circumstances. Claude agents integrate client data from CRM systems, market feeds via AWS Data Exchange and macroeconomic indicators to generate customized proposals. The system also produces client-ready reports automatically, with clear reasoning, backtested performance and risk scenarios, and it explains complex concepts in accessible language.